A nightly Python job at a retail chain prints the company-owned plugin collections in Claude Enterprise and then checks on one in particular. Its author has written a hand-rolled paging loop and wants to delete it.

In the Plugins API (Claude Enterprise only), these collections are marketplaces. The Python SDK's `list` method fetches further pages by itself as you iterate, and `owner_type="organization"` restricts results to organization-owned ones. To fetch a single marketplace, `retrieve` calls `GET /v1/organizations/plugin_marketplaces/{marketplace_id}`. Both calls need an Enterprise Admin API key with `read:plugins`.

```python
client = anthropic.Anthropic()

marketplaces = client.organization.plugin_marketplaces.list(owner_type="organization")
for marketplace in marketplaces:
    print(f"{marketplace.id}: {marketplace.name}")

marketplace = client.organization.plugin_marketplaces.retrieve(
    "marketplace_01Lp8uM5qS1yG6tV3aW4kQ7r"
)
print(f"name: {marketplace.name}")
```